A concert-piano rental company's agent checks three venues' loading instructions, one run per venue. The developer assumed that each finished run shut its browser down, so his code creates a fresh one every time and never cleans up.

In Anthropic's Python and TypeScript SDKs, the tool runner never closes a browser or computer toolset (both are in beta). One driver instance, the object that operates the browser or desktop, can therefore serve several runs, and closing it is the developer's job. In this Python sketch, `ExampleBrowser` is a made-up stand-in for a real provider's class, and `client` is `Anthropic()`:

```python
with ExampleBrowser() as browser:
    for task in ["Read venue A's page.", "Read venue B's page."]:
        runner = client.beta.messages.tool_runner(
            model="claude-opus-5-6",
            max_tokens=1024,
            tools=[browser],
            messages=[{"role": "user", "content": task}],
        )
        for message in runner:
            print(message)
```

TypeScript code calls `await browser.close()` in a `finally` block.